**Why a dynamic workflow keeps its plan in code**

A Claude Code dynamic workflow holds its plan in a JavaScript orchestration script instead of a model's context window. Three things follow from that design. Every item receives the same treatment. Verification takes place because the script says so. And one run can coordinate dozens to hundreds of agents, within the runtime's cap of 1,000 agents per run. The trade-off is token use, which is substantially higher when many subagents are at work.